After a company reorganization, Kenji moves an internal training app to a different Zoom account, and sign-in no longer returns zero. He wants to know whether the credentials or the account are at fault.

The Zoom plugin's guide for the Windows Meeting SDK (in `anthropics/knowledge-work-plugins`, written for v6.7.2.26830) lists these authentication codes:

| Code | Name | Meaning and fix |
|---|---|---|
| 0 | `AUTHRET_SUCCESS` | Authentication succeeded |
| 1 | `AUTHRET_KEYORSECRETEMPTY` | The SDK key or secret is empty; verify the JWT token string is not empty |
| 2 | `AUTHRET_KEYORSECRETWRONG` | The SDK key or secret is incorrect; check that app credentials match |
| 3 | `AUTHRET_ACCOUNTNOTSUPPORT` | The account does not support the SDK; verify it has SDK access |
| 4 | `AUTHRET_ACCOUNTNOTENABLESDK` | The account does not have the SDK enabled; enable it |

Codes 1 and 2 send Kenji to the token and credentials, while 3 and 4 send him to the account.